# From Manifesto to Sketch: The Sequence in the algorithmic-art Skill

The algorithmic-art skill, part of Anthropic's anthropics/skills repository, divides the making of generative art into two steps that happen in a fixed order.

**Step 1: the philosophy is written.** Claude's first task is to create an algorithmic philosophy. The skill's term refers to a computational aesthetic movement that is afterward expressed through code, and it suggests approaching the task like writing a manifesto for a generative art movement. The product is a .md file. Static images and templates are ruled out as the result of this step.

Three critical guidelines govern the writing. Redundancy is to be avoided, so each algorithmic aspect appears once unless a second mention adds new depth. Craftsmanship is the thing to be emphasized repeatedly. Creative space must be left open.

**Handoff: the philosophy is received.** The skill calls the reader of the philosophy "the next Claude" or "the next version", and says that the same version receives the philosophy and expresses it in code. The guideline on creative space serves this reader: the text should be specific about algorithmic direction but concise enough to leave room for interpretive implementation choices. It must also guide the next version to express ideas algorithmically and not through static images. The skill states the principle as "Beauty lives in the process, not the final frame."

**Step 2: the philosophy becomes p5.js art.** In the manifesto analogy, this phase is writing the algorithm that brings the movement to life. It yields .html files for the interactive viewer and .js files for the generative algorithms, which join the .md philosophy as the skill's three kinds of output.